The IAM role looks right, the code is deployed, and still the caption writer for a pet-adoption site stops on its first run. The AWS call that should return an identity token raises `OutboundWebIdentityFederationDisabledException`.

The app uses Workload Identity Federation, exchanging an AWS-signed OIDC token from STS `GetWebIdentityToken` for access to the Claude API. This exception means that **Outbound web identity federation** has not been enabled. It is an account-level flag in AWS and is off by default, so editing the role will not clear the error.

There are two ways to turn it on. In the AWS console, open **IAM**, select **Account settings**, and enable **Outbound web identity federation**. Alternatively, run this Python one-liner with `boto3`:

```bash
python3 -c "import boto3; boto3.client('iam').enable_outbound_web_identity_federation()"
```

Until the flag is on, calls to `GetWebIdentityToken` fail with that exception.